**What prefix should a file watcher use?**

Marco maintains a customer-support bot for a bike-sharing service. He is writing a small job that picks up new cases for his colleagues to review, and he pointed it at the top level of the company's bucket, guessing at folder names.

No guessing is needed. With customer-owned storage under Enterprise Frontier Safeguards (EFS, in beta) on Claude Platform, Safety Case files go in a folder named after the Anthropic organization ID. Two example paths:

```
<organization ID>/review-cases/<id>.json
<organization ID>/review-responses/<case_id>.json
```

Marco starts every path with his organization's ID and watches `review-cases/` beneath it. Safety Cases reach the bucket through a setting of their own: **Safety Case and Transcript storage** in the Claude Console, or `inference_data_privacy.transcripts_storage` in the Admin API. Reviewing them falls to his team, because Anthropic Human Review is always off with EFS.